Consider an identity provider that puts `https://idp.internal:8443` in the `iss` claim of its JWTs. That address can be registered as `issuer_url` for Workload Identity Federation on Claude Platform, provided Anthropic never needs to fetch it and only compares the two strings. Three JSON Web Key Set (JWKS) configurations give that result: `inline` mode, `explicit_url` mode, and `discovery` mode with `jwks.discovery_base` set.